**I'm new to Linked billing. A customer disconnected our app last week and now wants to come back. Do I need to create a new user profile for them?**

You can keep the one you have. Linked billing is the Claude API beta feature through which a customer's Claude organization pays for your app's Claude usage. When a connection ends, your app still exists, and no new connection takes its place, the customer's profile reads **Unlinked** on your User profiles page. You can link the customer again with that same profile. While they remain unlinked, expect requests billed to them to be refused with `user_profile_billing_not_authorized`, which typically begins within about 10 seconds of the connection ending.